The operations dashboard of a freight company checks on its route-planning agent with a timer, re-reading the whole history every few seconds. Dispatchers want to see activity as it happens.

Claude Managed Agents offers a live event stream for each session, delivered as server-sent events (SSE). The PHP SDK handles it in three steps under the beta namespace: open it with `$client->beta->sessions->events->streamStream($session->id, ...)`, iterate with `foreach ($stream as $event)`, and call `$stream->close()` once the loop has ended.

```php
$streamingClient = new GuzzleHttp\Client(['stream' => true]);
$stream = $client->beta->sessions->events->streamStream(
    $session->id,
    requestOptions: ['transporter' => $streamingClient],
);
// send the user.message event here

foreach ($stream as $event) {
    echo "{$event->type}\n";
    if ($event->type === 'session.status_idle' && $event->stopReason->type !== 'requires_action') {
        break;
    }
    if ($event->type === 'session.status_terminated') {
        break;
    }
}
$stream->close();
```

The streaming Guzzle client is needed because the default buffered client never returns for this open-ended stream. Each `$event` has a `type` that the dashboard can display.